**Q: My manager wants a go/no-go checklist before we schedule the Helm rollout of MCP tunnels for Claude Platform. What belongs on it?**

Five items, once you have access to the research preview:

1. **A tunnel.** Create one in the Claude Console, or use programmatic access and let the chart's setup hook create it.
2. **Tunnels API authentication for the chart**, either programmatic (Workload Identity Federation, recommended) or manual.
3. **A Kubernetes cluster** that you can deploy to with `helm` and `kubectl`.
4. **Outbound connectivity** from the cluster to `api.anthropic.com` (443 TCP) and the tunnel edge (7844 TCP and UDP).
5. **At least one running MCP server**, reachable from the cluster at an address you will list under `gateway.config.routes`.

If item 5 isn't ready, Anthropic's `hello-mcp` sample server can stand in for testing.